Unpublished findings, grant drafts and proprietary datasets stay private, according to Anthropic, which states that conversations, uploaded files and research data are not used to train Claude. Data retention is a separate control, and a team's admins are able to set the policies for it. Anthropic makes both statements about the Claude Team plan for scientists, its offer for verified academic and nonprofit research groups.